**I figured that if one Claude agent just writes "helper2, please take this" in its reply, helper2 would see it. I'm building on the Claude Cookbook's async multi-agent orchestration recipe in Python. Is that wrong?**

Yes, that's wrong. Plain text in an agent's turn goes nowhere. The `send_message` tool is the only way to reach other agents, and its description tells the model so:

```python
SEND_MESSAGE = {
    "name": "send_message",
    "description": (
        "Send a message to one or more other agents. It will appear appended to their next tool "
        "result. This is the ONLY way to reach other agents — plain text in your turn goes nowhere."
    ),
    "input_schema": {
        "type": "object",
        "properties": {
            "recipient_ids": {"type": "array", "items": {"type": "string"}, "minItems": 1},
            "content": {"type": "string"},
        },
        "required": ["recipient_ids", "content"],
    },
}
```

Both inputs are required: `recipient_ids`, an array of at least one string, and `content`, a string. Each recipient sees the message appended to its next tool result.